An astronomy app that writes nightly stargazing tips keeps a dependency sheet with two columns, "maturity" and "agreement." Its developer wants Claude data encrypted under a key the company holds, has found a program that grants this, and needs to fill in the new row.

The program is Enterprise Frontier Safeguards (EFS) on Claude Platform. In the maturity column it goes down as beta. In the agreement column, EFS is available under the customer's agreement with Anthropic, such as the Internal use only terms, the Commercial Terms of Service, and the Service Specific Terms.

EFS is one route to a customer-managed key (CMEK), an encryption key kept in the customer's own AWS KMS, Google Cloud KMS, or Azure Key Vault. It isn't the only route: Enterprise Data Controls also provides access, and an organization without EFS can contact its Anthropic account team.